An online bike shop runs a Claude support assistant. The team wants to try a friendlier prompt during business hours, compare it against the current one, and retreat quickly if answers get worse.

Agent versioning in Claude Managed Agents (beta) supports all three goals. An agent is a persisted configuration, each update that changes it creates a new immutable version, and sessions (individual runs) pin a version when created.

- **Iterate:** tweak the prompt or add a tool with `POST /v1/agents/{id}` without breaking sessions already running.
- **Compare:** A/B test versions side by side by starting sessions with `{type: "agent", id, version}`, giving each group a different version.
- **Roll back:** if the change regresses, start new sessions pinned to the earlier version.

None of this works if the shop calls `agents.create()` fresh on every run, so it creates one agent and reuses its ID.